# Comparison: batching, streaming and speed settings on Claude Platform

Developers who ask how to get results from Claude for a particular workload often mix up several separate mechanisms of the Messages API and the Message Batches API.

| Mechanism | What it does |
|---|---|
| `POST /v1/messages/batches` | Sends many Message creation requests to be processed at once |
| `stream` | Delivers a response incrementally with server-sent events |
| `speed` | Selects `"standard"` or `"fast"` inference |
| `service_tier` | Selects `"auto"` or `"standard_only"` |

**Batching** suits a set of requests whose answers can wait. A Message Batch starts processing as soon as it is created, but completion can take up to 24 hours.

**Streaming** concerns how one response is delivered. When the Messages API boolean `stream` is `true`, SDKs return a raw event stream. The TypeScript, Python and Ruby SDKs have a recommended alternative to setting the flag by hand, `messages.stream()`. That method sets `stream` on the caller's behalf and accumulates the events into the final message.

**Speed mode** concerns the rate of generation. In a batch request's `params`, setting `speed` to `"fast"` enables high output-tokens-per-second inference, and some models need the `fast-mode-2026-02-01` beta header for it.

**Service tier** concerns capacity. The optional `service_tier` value in `params` determines whether a request uses priority capacity, when that is available, or standard capacity.

As an example, labeling thousands of product descriptions for use the next day points to a Message Batch. Showing an answer on screen as it is produced, from a Python application, points to `messages.stream()`.